Leila maintains a help-desk bot whose conversations run to dozens of turns. Her code keeps a growing list of messages and uploads all of it with every new question, and she'd rather send just what is new.

Message threads, a beta feature of the Anthropic Python SDK, are designed for that. A thread keeps the conversation on the server, so each request carries only the new messages instead of the whole history. It is created with `client.beta.messages.thread(...)`, which takes what `create()` takes.

```python
thread = client.beta.messages.thread(
    model="claude-sonnet-5-6",
    max_tokens=1024,
    system="You are a support agent for Acme.",
)
```

Creating the thread makes no request: nothing is sent until the first turn, which Leila starts with `thread.send()`. A retry after a failed call can still resend the whole history.